Model requests from a Managed Agents (beta) agent can be pinned to `"us"` or to `"global"` geography. There are two places to make that choice: in the agent's `model` object when the agent is created, or in a `model` override that affects one session only. Both places use the same key, `inference_geo`. The example below sets it for a single session.

```typescript
agent: {
  type: "agent_with_overrides",
  id: "agent_abc123",
  model: { id: "claude-opus-5-6", inference_geo: "global" },
}
```